Claude Opus 5.6 and Claude Fable 5.2 are examples of Covered Models, a group of Claude models that require 30-day data retention. If an iOS or macOS app authenticated with App Attest calls one of them, Anthropic keeps both the response and the request, with the earlier messages included in that request. The developer should declare this retention in two places: the app's App Store privacy details and its privacy policy.